**The last two steps of a sandbox chart reinstall: owner references, then volumes**

The owner-reference update (step 6 of the move to the Agent Sandbox `v1beta1` API) follows a reinstall of the self-hosted Claude Managed Agents sandbox chart on GKE. It keeps deleted sandboxes from leaving volumes behind, but any sandbox removed before it ran has already left one. Find those by comparing two lists:

```bash
kubectl -n cma get pvc
kubectl -n cma get sandboxes
```

Delete a volume only if it is named `workspace-<sandbox-name>` and that sandbox is missing from the second list. Deletion destroys the volume's files permanently.